`user_profile_id` is the only end-customer identifier that a platform sends to Claude on Amazon Bedrock for an end customer who doesn't use Enterprise Frontier Safeguards (EFS). A platform is a company that serves Claude to its own customers. No Bedrock project is needed, so this Python call with the Anthropic SDK carries no project header:

```python
from anthropic import AnthropicBedrock

client = AnthropicBedrock(aws_region="us-east-1")

message = client.messages.create(
    model="us.anthropic.claude-fable-5-2",
    max_tokens=128,
    messages=[{"role": "user", "content": "Hello"}],
    user_profile_id="uprof_011CZkZCu8hGbp5mYRQgUmz9",
)
```

Serving Claude Fable models to such a customer also requires the account's retention mode to be `aws_review` in that Region.